Linked billing, which lets a Claude Console organization pay Anthropic directly for Claude usage in a third-party app, isn't available during the beta to organizations with HIPAA, FERPA, or CMEK requirements. The reason is where requests run. Linked requests run in the app's organization, so the linked organization's business associate agreement (BAA), encryption keys, and retention settings, including zero data retention, don't apply to them.